design-space-explore is a skill in the Claude for Manufacturing plugin, published in the anthropics/claude-plugins-official GitHub repository. It produces a batch of CAD variants directly in Autodesk Fusion by taking an engineer's existing model and applying changed parameter values to it. Two limits define the skill: it never designs a part from scratch, and it never overwrites the base model. Each variant it makes is a new document with a clear name, so the original stays as the engineer left it.